Freelance translator Ingrid is weighing whether to pay for Claude month by month or once a year. She is subscribing from her Android phone and hesitates to tap anything, worried that she will be charged before she gets to pick.

When signing up for the Claude Pro plan on Claude for Android through the "Want more Claude?" card in Settings, the billing choice comes before payment. Ingrid taps "Upgrade" on the card and then "Pro." Next she chooses between monthly and annual billing, and after choosing she taps "Get Pro plan." The payment instructions for the in-app purchase follow.

This order applies to the "Want more Claude?" card. If Settings displays a "Claude Pro" card instead, Ingrid would tap its button that starts with "Get Pro plan" and proceed to the payment instructions, skipping the step of choosing monthly or annual billing.